**Why the last line of a Claude Code stream may not be the answer**

Code that consumes the newline-delimited JSON from Claude Code's non-interactive mode (`claude -p` with `--output-format stream-json`) should not assume the final line carries the outcome. A task notification, for example, can follow a result and begin a new turn. To collect the final response text (if any), the cost total so far, and the session metadata, inspect `type` on each event and pick out every `result` message; a successful one contains those values.